**Is it true that Claude can now log in to websites using my password manager?**

Yes, if the password manager is 1Password and you work on a Mac. On July 16, 2026, Anthropic announced a beta integration between Claude and 1Password. It lets Claude use logins stored in 1Password to finish browser tasks that need a sign-in, and Claude does this without seeing the password. The announcement labeled the feature as a beta and named Mac as the platform, so those two conditions are part of what Anthropic described on that date.